One birdwatcher's identification chat feels slower than everyone else's: each question triggers a failed small request and then a full upload, turn after turn. The app uses message threads (beta `message-threads-2026-08-12` on the Claude Messages API, Python, `claude-opus-5-6`) and answers every `thread_not_found` with a replay, a new thread built from the complete transcript. For a conversation the API can't store, that cycle never ends.

A boolean breaks it:

```python
# after a successful create request
replayed = previous_id is not None

# after a successful continue request
replayed = False

# when a continue request fails
if code == "thread_not_found" and replayed:
    threaded = False
```

A first turn has no stored `previous_id`, so it doesn't set the flag; only a create request that replaced an existing thread does. One working continue clears it. A `thread_not_found` while it is set ends threading for that conversation, and turns go out without `thread`.